An analyst at an investment firm is transferring from the equities desk to another department. Sun-hee, the firm's identity administrator, needs to take him off the equities team in Claude Enterprise without touching anyone else on it.

Removing one User from an RBAC Group is a single call in the Claude API's beta organization endpoints, and it takes two IDs in the path:

```
DELETE /v1/organizations/rbac_groups/{rbac_group_id}/members/{user_id}
```

Here `{rbac_group_id}` is the equities group and `{user_id}` is the analyst. The call does not work on every group: membership of groups provisioned by an identity provider, marked with source type `"scim"`, cannot be modified via the API. Sun-hee should also keep the full path intact, since `DELETE /v1/organizations/rbac_groups/{rbac_group_id}` is the endpoint that deletes the group itself.